Activity summaries in the Claude Enterprise Analytics API report organization-level daily, weekly, and monthly active users. Three fields cover Chat and Cowork unified, the experience that brings Cowork's features into claude.ai chat:

```
chat_cowork_unified_daily_active_user_count
chat_cowork_unified_weekly_active_user_count
chat_cowork_unified_monthly_active_user_count
```

A user counted in these fields can be in the chat or Cowork counts as well. That happens on a day when some of the user's activity is still reported under chat or Cowork, or when a weekly or monthly window holds activity of both kinds, even on different days.